**Which kinds of machines qualify for Claude federation with Idira SWA?**

Kubernetes pods, virtual machines and bare-metal hosts all qualify. The condition is that the SWA Agent runs on the workload's host. The agent belongs to Secure Workload Access (SWA), Idira's SPIFFE implementation, and it is where the JWT-SVID, the short-lived identity token, gets fetched from.

Workload Identity Federation then exchanges that token for an Anthropic access token to the Claude API. Packaging differs by environment in the file-based setup: spiffe-helper, the tool that keeps the token current in a file, runs as a sidecar container on Kubernetes and as a system service on a VM or bare-metal host.